According to the timeliness chart at a car-rental FAQ assistant, the review team missed a deadline. A request from Anthropic to investigate some messages was answered on day seven, but the chart's script first saw it marked finished on day eight and scored it late.

The script measures the wrong moment. In the Enterprise Frontier Safeguards beta, such a request is a Safety Case, and a team has 7 calendar days to respond. The limit applies to writing a valid response file to `review-responses/`. Anthropic checks that prefix on a schedule, and a valid file written inside the window counts even when the check finds it after the window ends.

The chart should use the time of the write, not the time when `status.type` turned `closed`. This holds for valid files only, and Anthropic sends no word when a file is invalid.